**My server is going to receive Zoom Phone webhooks, and I want to verify their signatures. What do I put in my environment, and where does the value live?**

Set either `ZOOM_WEBHOOK_SECRET` or `WEBHOOK_SECRET_TOKEN`. The Zoom Phone reference in the partner-built Zoom plugin for Claude gives these two names as alternatives in a single row, used for webhook signature verification, and rates the setting as recommended rather than required. The value is the Secret Token for your event subscriptions, and the path to it is Zoom Marketplace -> Features -> Event Subscriptions -> Secret Token.